**How the Zoom plugin's meeting architecture repairs missed webhook events**

The partner-built Zoom plugin in the GitHub repository anthropics/knowledge-work-plugins includes a reference titled "Distributed Meeting Creation and Event Processing with Fallbacks". One of its distributed state rules is that meeting state is event-sourced or projection-based, not only request-response based. A projection is the stored view of a meeting that workers build from incoming webhook events, so an event that never arrives leaves that view out of date.

The reference's fallback matrix covers this case. A missing webhook event is detected via reconciliation lag, and the fallback is to poll the Zoom REST API and repair the projection. An example scheduler does the detection:

```ts
export async function reconcileLaggingMeetings(
  deps: {
    lock: { acquire: (k: string, ttlMs: number) => Promise<boolean>; release: (k: string) => Promise<void> };
    stateStore: { listLagging: (ageMs: number, limit: number) => Promise<Array<{ meetingId: string; hostUserId: string }>> };
    reconcile: (meetingId: string, hostUserId: string) => Promise<void>;
  },
) {
  await withLock(deps.lock, 'zoom:reconcile:leader', async () => {
    const lagging = await deps.stateStore.listLagging(5 * 60_000, 250);
    for (const item of lagging) {
      await deps.reconcile(item.meetingId, item.hostUserId);
    }
  });
}
```

Leader election comes from the `withLock` helper, which tries to acquire a distributed lock, returns without running the function if it fails, and releases the lock afterward if it succeeds. Only the instance that holds `'zoom:reconcile:leader'` therefore runs reconciliation. That leader asks the state store for meetings lagging by an age of 5 minutes (`5 * 60_000` milliseconds), up to a limit of 250, and awaits `reconcile` for each meeting in turn rather than in parallel.